Minutes into a release that started labeling a robotics club supplier's traffic, an on-call engineer at an API reseller sees errors on older chats and reaches for the feature flag to turn labeling off.

The release sends the ID of a `passthrough` user profile, the type for a company that buys Claude API access from you, in the `anthropic-user-profile-id` header. Conversations that began unlabeled now switch from no ID to that ID, and three effects are expected in them. The API can drop earlier thinking blocks. Token counts can leave those blocks out. A request to continue a message thread returns `404`, after which the SDK thread helper replays the conversation in a new thread.

The flag should stay on, because these effects aren't grounds for withholding the ID. Turning it off would itself be another switch, from the `passthrough` ID back to none.